**Isn't an admin-level key the more powerful one?**

*My coworker says the Compliance API needs its own key just to read roles and groups. That sounds wrong, because our Admin API key should outrank anything else. Who's right?*

Your coworker is right. On the Compliance API's organization, user, role, group, and settings endpoints, an Admin API key (prefix `sk-ant-admin01-...`) is refused with 403 Forbidden. These endpoints accept a single credential type, the Compliance Access Key, whose prefix is `sk-ant-api01-...`.

You create a Compliance Access Key in claude.ai. If your parent organization is enrolled in Centralized Management, you can create it at admin.claude.com. Send it in the `x-api-key` header in place of the Admin API key.